`add_to_cart`, `update_cart_item` and `remove_from_cart` are the three cart write tools of storefront-mcp-server in the `anthropics/commerce-agents` repository, and each one is gated. `add_to_cart` is provenance-gated and capped. `update_cart_item` requires either provenance or cart membership, and it is capped too. `remove_from_cart` requires provenance or cart membership, with no cap listed for it. Provenance is the per-connection record written by the reads `search_products` and `get_product_details`, and order items count toward it as well.